Priya administers build pipelines for a game studio. One pipeline runs Claude Code unattended and is set to ride out overload, so she is puzzled when most overload responses get retried while one particular request is dropped.

Her pipeline uses the retry watchdog, `CLAUDE_CODE_RETRY_WATCHDOG=1`, which keeps Claude Code retrying `429` and `529` capacity errors past `CLAUDE_CODE_MAX_RETRIES`. A response can still be marked as not retryable. On Claude Code v2.1.311 or later, a request outside fast mode stops being retried when a `429` or `529` arrives with this header:

```text
x-should-retry: false
```

There is one exception: when the API couldn't check her usage credits, Claude Code still retries the request. To explain the dropped request, Priya should find out whether its response carried the header and whether the pipeline runs v2.1.311 or later.